The `settings.json` documentation at code.claude.com is where Anthropic directs readers for more information on setting permissions for Claude Code. The pointer appears in "Using CLAUDE.md files: Customizing Claude Code for your codebase," a guide dated November 25, 2025, at the end of its advice on connecting Claude to custom tools and MCP (Model Context Protocol) servers through CLAUDE.md, the file that gives Claude persistent project context.